**Q: Can't an AI agent just tell when someone has slipped malicious instructions into its input? Why add a filter in front of it?**

No, not reliably. Anthropic's guide "Zero Trust for AI agents" states that agents cannot reliably distinguish between legitimate instructions and malicious payloads embedded in user input. Leaving the judgment to the agent therefore means relying on a component that may not be able to tell the two apart. The guide's answer is input validation, which works as an external filter: it sits outside the agent and rejects suspicious content before the agent processes it. The guide covers this control under the heading of input sanitization and describes it at three capability tiers, named Foundation, Enterprise and Advanced.